Every quarter, someone reopens the same rejected AI project, and an operating partner is tired of the argument. He wants a review sheet that records it.

The `ai-readiness` skill in the private-equity plugin of Anthropic's anthropics/financial-services repository outputs one page for the operating partner, in five parts. It gives the top 5 opportunities across the portfolio, with owner and 30-day first step. It lists 2-3 replays, playbooks that hit multiple companies at once. Each company gets a one-line Go or Wait, with what unblocks each Wait. A "What we're NOT doing" list covers opportunities that looked good on paper but failed a gate, one of the skill's readiness questions, which saves him from relitigating them every quarter. Last comes the aggregate EBITDA contribution, split between Year 1 quick wins and Years 2-3 scale.